During planning at a landscaping-proposal startup, an engineer suggests a shortcut: widen the permissions of the machine identity that bills customers, so the same identity can also pull each contractor's Claude usage. It would save managing a second secret.

Skip that shortcut. The identity in question is the operator service account of the startup's Linked billing app, a feature of the Claude Platform OAuth Beta Service. Its federation rule grants `workspace:developer` by default, which is the scope that status checks and the unlink endpoint require. Adding `org:admin` would do far more than open usage reports, since that scope covers the entire Admin API.

Leave the operator service account as it is. For the Usage and Cost Analytics API, use a different Admin API credential, for instance an Admin API key or an OAuth access token with the `org:admin` scope.